# A conversation about building a product-review summarizer on the Claude API

Priya is planning an agent that calls a `fetch_reviews` client tool, which runs in her own code. Her colleague Tomás looks over the plan.

**Priya:** I assumed I'd have to parse the `tool_use` blocks myself and send back the `tool_result` blocks.

**Tomás:** Someone has to run each tool and return its results, errors included. The SDK's tool runner will do both jobs for you. Write it by hand if you need custom control over execution.

**Priya:** I do, because I want my own queue in front of the review site. Once I have the reviews, I'd paste them into the `system` prompt as background.

**Tomás:** Strangers wrote those reviews, so treat them as untrusted. An attacker who can post one might bury instructions in it that try to redirect Claude, which is called indirect prompt injection. The same goes for webpages, inbound email, user uploads and third-party APIs. Leave that material inside the `tool_result` block, and out of `system` prompts and plain user `text` blocks.

**Priya:** Can I still add a note of my own, such as a request to keep the summary short?

**Tomás:** When the assistant turn called only client tools, yes, as a `text` block after all the results. Placing it before a result gets you a 400 error.

**Priya:** My agent has a server tool as well, the kind my code doesn't run.

**Tomás:** Then check whether the turn called it and has no result block for it yet. In that case your `user` message must consist of `tool_result` blocks alone. Added text ends the turn early, and if Claude called the server tool directly, the request fails with a 400 error that names the unresolved tool.